**How long a background session waits for an npm update**

Ten seconds was the longest that Claude Code, before v2.1.257, would wait to open or dispatch a background session while a different Claude Code process downloaded an npm update. A download that took longer produced `Couldn't start the background service`. Release v2.1.257 raised the limit for these agent view (research preview) actions, keeping the wait going for up to two minutes as the install ran. Once that time passed, the attempt still failed, but with a message identifying the cause: `Claude Code is being updated by npm on this machine`.